Claude Tag handles policy lookups in Slack. Ask in the channel where the question comes up, and request the document along with the answer:

```text
@Claude what's our policy on data retention, and which doc says so?
```

Including "which doc says so?" keeps the answer checkable, because you can open what Claude read. Searching sources such as Google Drive, Notion or Confluence requires the channel to have a "Knowledge and docs" connection.